**Q: What time and cost records does the Claude Code Migration Kit's stress-test prompt leave behind?**

`prompts/03-stress-test.md` leaves two. The report ends with an estimated duration for the translation fan-out, in wall-clock and active-attention minutes, derived from the manifest size and the pilot's per-file timings. It also appends one timestamped line to `migration/cost-log.tsv`, creating the file with this header if it is absent:

`step\ttimestamp\twall_clock_min\ttokens\tsubagents\tmodel`

Rows are plain tab-separated values with no `key=` prefixes, and `unknown` fills in where a value isn't available. The step number and values vary, but a valid row has this format:

```
3	2026-06-11T14:02Z	21	2035336	35	claude-sonnet-4-6
```